**Decision Guide: Which Zoom Phone Endpoint Fits an Administrative Task?**

Each question below leads to a method, path and operation ID from the Zoom Phone API inventory in the partner-built Zoom plugin (anthropics/knowledge-work-plugins). Paths follow the base URL `https://api.zoom.us/v2`.

**Does the task concern firmware?** To see the updatable firmwares, use GET `/phone/firmwares` (`ListFirmwares`). For firmware update rules, list with GET or add with POST on `/phone/firmware_update_rules` (`ListFirmwareRules`, `AddFirmwareRule`). With a rule ID in hand, use `/phone/firmware_update_rules/{ruleId}`: GET reads the rule (`GetFirmwareRuleDetail`), PATCH updates it (`UpdateFirmwareRule`) and DELETE deletes it (`DeleteFirmwareUpdateRule`).

**Is the target an emergency service location?** Without a location ID, go to `/phone/locations`, where GET lists locations (`listLocations`) and POST adds one (`addLocation`). With an ID, go to `/phone/locations/{locationId}` and choose GET (`getLocation`), PATCH (`updateLocation`) or DELETE (`deleteLocation`).

**Is it a group's policy or its phone settings?** A policy is read with GET and changed with PATCH on `/phone/groups/{groupId}/policies/{policyType}` (`GetGroupPolicyDetails`, `updateGroupPolicy`). Group phone settings are read with GET `/phone/groups/{groupId}/settings` (`getGroupPhoneSettings`). These three operations make up the whole Groups tag.

**Is it the account's inbound blocked statistics?** List them with GET or delete them with DELETE on `/phone/inbound_blocked/extension_rules/statistics` (`ListAccountLevelInboundBlockedStatistics`, `DeleteAccountLevelInboundBlockedStatistics`).

**Should a phone number be blocked for all extensions?** Mark it with PATCH `/phone/inbound_blocked/extension_rules/statistics/blocked_for_all` (`MarkPhoneNumberAsBlockedForAllExtensions`).